**I'm just getting started with Zoom Team Chat. How do I look people up, both my own contacts and coworkers across the company?**

Use the Contacts tag of the Zoom Team Chat API, which has three operations, all GET:

| Endpoint | Purpose | Operation ID |
|---|---|---|
| `/chat/users/me/contacts` | List the user's contacts | `getUserContacts` |
| `/chat/users/me/contacts/{identifier}` | Get a contact's details | `getUserContact` |
| `/contacts` | Search company contacts | `searchCompanyContacts` |

The first two paths contain the literal segment `me` rather than a `{userId}` parameter. Company search sits at `/contacts`, with no `/chat` prefix. The Zoom plugin's `team-chat.md` reference in anthropics/knowledge-work-plugins gives these paths relative to `https://api.zoom.us/v2`.